**Signing in to an MCP server from TypeScript with a private key**

With JWT Bearer Assertions, the recommended credential format for MCP (Model Context Protocol) client credentials, the client signs a token with its private key and the authorization server validates the signature using the client's registered public key. The signing key itself is not transmitted. A TypeScript client supplies its ID, the key, a signing algorithm and the pinned issuer to `PrivateKeyJwtProvider`, which `@modelcontextprotocol/client` exports:

```typescript
const provider = new PrivateKeyJwtProvider({
  clientId: "my-service",
  privateKey: process.env.CLIENT_PRIVATE_KEY_PEM,
  algorithm: "RS256",
  expectedIssuer: "https://auth.example.com",
});
```